A chess coaching platform tags its infrastructure by environment, so its developer appends `-prod` to the stack name in a deploy command copied from the Claude Console. CloudFormation won't deploy it.

The command creates the AWS resources for customer-owned storage, the Enterprise Frontier Safeguards (EFS, in beta) option that keeps Sealed Safety Data in your own Amazon S3 bucket. Its template accepts exactly one stack name, `anthropic-storage-<RoleDigest>`, and refuses any other. `RoleDigest` is a 20-character value that is already in the command, so there is nothing to look up.

The fix is to run the **Connect storage** dialog's deploy command as shown, with its prefilled values untouched, from the folder that holds the setup file. Success looks like this line, printed along with the stack's name:

```text
Successfully created/updated stack
```